**Two credentials, two spans: what each one covers in an MCP tunnel**

Every running MCP tunnel stack on Claude Platform (research preview) holds a tunnel token and a server certificate, however they were provisioned. They belong to different components and cover different stretches of the path, so it helps to lay out the path first.

Inside your network are cloudflared (Cloudflare's open-source connector), the proxy (Anthropic's routing component) and the upstream MCP server that answers requests. Outside it are the tunnel edge, on the Cloudflare network, and the Anthropic back end.

| | Tunnel token | Server certificate |
| --- | --- | --- |
| Used by | cloudflared | the proxy |
| Purpose | authenticates the outbound connection | presented during the inner TLS handshake |
| Far end | the tunnel edge | Anthropic's back end |

**The short span.** The token's connection runs from cloudflared to the edge, at `198.41.192.0/19` or `2606:4700:a0::/44` on port 7844, TCP and UDP. It is egress traffic and needs no inbound port. Cloudflare operates those edge servers and the network beneath them, while Anthropic provisions and controls the tunnel running over them, which explains the alias "Anthropic-operated tunnel edge".

**The long span.** Inner TLS is a second handshake, carried inside the tunnel's plaintext WebSocket stream, and it reaches all the way from Anthropic's back end to the proxy. The certificate must be signed by a CA registered on the tunnel. Only you hold its private key, so the transport provider cannot read request or response payloads. The edge and cloudflared both lie within this span and handle ciphertext only. Payloads first become readable in your network at the proxy, where inner TLS terminates.